Porting the claude-api skill's eval runner to Python or another project language should preserve how it behaves. The port accepts `--variant`, `--model` and `--reps`, names files by rep so it can resume, backs off, caps wall-clock time per case, and records failures in a sidecar. It must also stop when a sha of the runner file and `_state.json.harness_paths` no longer matches, waiting for the human user, never a coding agent, to approve again. This check mirrors the harness-integrity gate and `--approve-harness` flag of `runner-scaffold.mjs`.